Commuters using a language-practice app lose signal in every tunnel. The developer's fix was to download past events first and then start listening again, yet a reply still vanishes occasionally.

The order of those steps is the flaw. A Claude Managed Agents session's live Server-Sent Events stream delivers only events that occur after it opens, so an event emitted between the download and the new connection reaches neither. The consolidation pattern closes this window by overlapping the two on every connect or reconnect:

1. Open the stream, `GET /v1/sessions/{id}/events/stream`, first.
2. Fetch the history, `GET /v1/sessions/{id}/events`, to cover any gap.
3. Process the history, then the live stream, deduplicating by event ID.

Because the stream is already open while the history loads, some events can turn up in both places. Remembering the IDs already handled keeps the learner from seeing a reply twice.